**`agent_id` and `workspace` describe the caller and its session**

`agent_id` and `workspace` are Anthropic-set claims in a Claude Managed Agents workload authorization grant, the JWT that identifies an agent to an authorization server (beta, by request). `agent_id` normally names the agent making the call. For an inline agent or an outcome evaluation, it carries the ID of the session's agent instead. `workspace` gives the ID of the workspace in which the session runs, for example `wrkspc_01JwQvzr7rXLA5AGx3HKfFUJ`.